An organization admin at a podcast hosting company wants an audit log of changes in the team's standalone Claude Console organization. She opens `platform.claude.com/data-controls/compliance` to switch on the Compliance API, which provides that log through its Activity Feed, and gets a page-not-found error.

That error tells her about eligibility. When an organization's Compliance page in Claude Console shows a page-not-found error, the organization is not eligible for self-service enablement of the Compliance API. The same conclusion applies when the page loads but has no **Compliance API** section.

Self-service enablement in Claude Console is open to eligible standalone organizations, where an organization admin turns the feature on. Checking this page is how she learns whether a given production or test organization qualifies, and she can do so before building anything against the feed.